**Was there a talk at Code w/ Claude 2026 about agents that learn on their own? I can't remember what it was called.**

Yes. The session was titled "Memory and dreaming for self-learning agents," and it was part of Code w/ Claude 2026. Its subject was how two things, memory and dreaming, turn Claude Managed Agents into self-learning systems. Dreaming, as the session's listing describes it, verifies and enriches an agent's memory between sessions. The page for the talk on claude.com offers a recording to watch.